A store manager clicked "No" on the agent's proposal to swap the window display, and the screens changed anyway. The digital-signage company's developer checks the approval code and finds that it correctly sent `"result": "deny"` in its `user.tool_confirmation` event. The container image, however, has not been rebuilt in a long while.

The display swap is a custom tool on a Claude Managed Agents agent, executed by the Python SDK's session tool runner, `client.beta.sessions.events.tool_runner`. That helper is meant to run allowed custom tool calls and send their results. An older version of it can run a call even though the call was denied, which matches this symptom. The fix is to rebuild the image with the latest release of the `anthropic` Python package. The company's own event loop continues to send confirmations, since the runner does not send them.